How far back can a date picker go? A developer at a biotech lab is building a search tool over desktop Claude Science and Claude Code sessions and has hard-coded a six-year range for every organization.

Those sessions run on users' machines, so the Compliance API's local session endpoints (`/v1/compliance/apps/sessions/local`, Claude Enterprise only) return them. Six years is only the default retention for local transcripts. When an organization has set a finite custom conversation retention period, transcripts are kept for that period. In organizations with HIPAA readiness enabled, they are kept for 30 days. Make the range a per-organization setting, and copy transcripts into the tool's own index before the applicable period ends if older results should remain searchable.